**Four causes behind `user_profile_billing_not_authorized`, in checking order**

`user_profile_billing_not_authorized` is the Claude API's `403` for a linked billing request (Claude Platform OAuth, beta) whose named user profile can't be billed through any connection. A connection is the record tying a customer's Claude organization to one of your user profiles. The response is silent on the reason, so work down this list:

1. The request itself is faulty.
2. The customer never linked through this app.
3. The connection has ended.
4. The status reads `connected`, yet the request is refused.

To separate causes 2 to 4, check whether the customer is linked through the app you expect.